Preset CLI Skills, a Claude marketplace plugin built around the `sup` command-line interface (CLI), comes with a stated limit on its scope. The listing says to use it only for CLI workflows and names two cases where it should not be used. One is work done solely through MCP, the Model Context Protocol. The other is standing in for direct API calls when the user wants HTTP/SDK code.